Priya leads the engineering team behind a hotel booking assistant. In its logs she keeps seeing the same pattern: one specialist subagent looks up a reservation, and another one acts on that result a moment later. She wonders whether they should be one agent.

Anthropic's single-agent-loop-kit, a reference implementation for moving a multi-agent system toward one agent loop, has a step for this case. Step 2, "Merge two subagents" (`skill/steps/02-merge.md`), applies to a row whose verdict is `merge:<other>`, where `<other>` names the partner agent. That verdict fits two subagents that chain on each other's output, read the same data, or run together in most traces. Priya's pair matches the first condition. If she has several candidate pairs, the step has her handle them one pair at a time.